**I'm new to Claude Managed Agents and want my agent to use bash and the file tools. Is there some flag or header my requests need first?**

Yes, a beta header is required, and its value is:

```
managed-agents-2026-04-01
```

Bash and the file tools (`bash`, `read`, `write`, `edit`) belong to the agent toolset, the collection of built-in tools in Claude Managed Agents. That toolset is in beta on every model, and `managed-agents-2026-04-01` is the one header listed as required for it. Don't mix it up with `agent_toolset_20260401`, which carries a similar date. That second identifier is what you use to enable the full toolset when creating an agent, while the first is the beta header.